Two files arrive on a core facility analyst's desk, one with gene counts and one with open-chromatin peaks, and their lists of cells don't fully overlap. He wonders which cells a joint analysis will use. In the bio-research plugin's scvi-tools skill, the MultiVI reference settles this in the first step of its `analyze_multiome` pipeline, which keeps only cells present in both modalities (RNA and ATAC):

```python
common_cells = adata_rna.obs_names.intersection(adata_atac.obs_names)
adata_rna = adata_rna[common_cells].copy()
adata_atac = adata_atac[common_cells].copy()
```

The intersection of the two `obs_names` indexes gives the shared cells. Both AnnData objects are then subset to that set and copied with `.copy()`. Any cell found in only one of his files is left out before RNA or ATAC preprocessing begins.